`fromDate`, `toDate` and `commitId` are inputs to the Tres Finance `triggerCommit` mutation that the `tres-data-collection-commit` skill, in the TRES Finance plugin for Claude Code, tells Claude to leave out in the normal onboarding flow so that Tres picks the defaults. The exceptions are a user who specifically asks for a date range or for a retry of a specific commit, a commit being one run of on-chain data collection. For a requested range, Claude passes `fromDate` and `toDate` in ISO 8601 UTC and confirms the range in the summary before the mutation runs.